CloudTrail event types on Claude Platform on AWS are assigned per API route, as either Management or Data. Among the Claude Managed Agents resources, every vault route under `/v1/vaults`, credential routes included, is a Management event, and so is every webhook route under `/v1/webhooks`. Session routes (`/v1/sessions`), environment routes (`/v1/environments`) and memory store routes (`/v1/memory_stores`) are Data events instead.